**Personal key: valid only while its user is a member**

A personal key is a type of Claude Platform API key linked to one user's account. Its usefulness ends with that user's membership: when the user is removed from the organization, the key stops working. A personal key scoped to the organization is also one of the credentials the Admin API accepts, so an admin script that authenticates with one loses access at that point.